Zero data retention (ZDR), when a platform offers it to end customers on certain Claude models, makes user profiles required for those customers' requests. A user profile is the Claude Platform record that lets Anthropic tell one end customer's requests from another's. On certain models the platform also needs ZDR terms before it offers end customers ZDR in promptable offerings. The ZDR terms aren't needed to offer any model with standard data retention.